**Two practices for a better draft in Claude Cowork**

Adding an example and asking for uncertainty flags both improve a draft from Claude Cowork, such as a competitive teardown. For the first, drop an example you like into the working folder, the folder Claude reads from, and Claude matches its structure and voice. For the second, add "flag anything you're not confident about" to the prompt, so you know where to look first during review.